**Q: We built v0 with the launch-your-agent skill's outbox mock for Slack. Am I right that going live shouldn't mean reworking the payloads the agent writes?**

That's right. Anthropic's launch-your-agent skill for Claude Managed Agents says that the payloads the agent already produces in the outbox, the JSON files holding its would-be actions, map 1:1 onto the real tool's arguments. The swap to the real connector is planned for v1 and consists of four changes:

1. Add the MCP server to `mcp_servers`.
2. Add a vault credential.
3. Add an `always_ask` gate.
4. Remove the outbox instruction from the system prompt.

The mapping holds because the outbox files were written from the start in the payload shape the real call takes.